# A setup script that fails on an account it just made

Priya, a platform engineer, wrote a Python script that creates a non-human identity for her build system and immediately assigns it to a workspace. Sometimes the second call says the identity doesn't exist.

This is expected lag in the Claude Admin API. On the service account endpoints, an object created seconds ago can briefly return 404, which the Python SDK raises as `anthropic.NotFoundError`. Catch that error and try again. The Claude Cookbook's helper makes up to six attempts, sleeps five seconds between them, and re-raises on the last:

```python
import time
import anthropic

def retry_on_not_found(call, attempts: int = 6, delay: float = 5.0):
    for attempt in range(attempts):
        try:
            return call()
        except anthropic.NotFoundError:
            if attempt == attempts - 1:
                raise
            time.sleep(delay)
```

Pass the call as a lambda. These endpoints live under `client.beta.organization` (`anthropic>=1.1.0`) and accept only an `org:admin` OAuth token.